# When Claude Desktop on third-party (3P) asks before Claude uses a site

In the built-in browser, the **Browser** pane of tasks and Code sessions, the session's permission mode decides whether the user sees a question before Claude acts on a site.

Two modes skip the question. In **Auto mode** or bypass permissions mode, in a task or a Code session on the device, Claude opens, reads, and acts on sites without asking, and this includes pages behind the user's sign-in. That behavior starts with Claude Desktop 19.28495.1; older versions ask in both modes. Three kinds of site still trigger a question: those on Anthropic's list of financial sites, those on the organization's private network (with some exceptions), and those that the site safety check flags for confirmation. A flagged site is exempt when an administrator lists it in `builtinBrowserAllowedDomains` under the `block` policy.

Every other mode asks the user to approve the site. Approval lets Claude read and interact with the site's pages as the user sees them, signed-in pages on that site included. The answers differ in reach:

- **Allow once** covers that page.
- **Allow for this session** covers the site in that session, for at most 24 hours.
- **Always allow** saves the site on the device until the user revokes it in **Settings**.

In version 19.28495.1 or later, a Code session on the device offers **Allow for this session** in place of **Allow once** for most sites. Where `mcpPersistentAlwaysAllowEnabled` is `false`, the question offers **Allow once**.